**A building assistant that outgrew its tool list**

Facilities staff ask an office-building assistant mostly about meeting rooms. Over time it was connected to MCP servers for lighting, lifts, parking and maintenance, and now every Claude API request carries all of those tool schemas, the definitions that describe each tool to the model.

Tool search fits here. The developer sets `defer_loading` on the rarely-used tools, and their definitions load only when needed. It pays once schemas run past roughly 10K tokens, a size MCP servers reach fast. Below that, the search step is overhead, so the first version with a handful of room tools was better off without it.

A smaller prefix does not automatically make a task cheaper, since the model may spend turns discovering tools, so the change should be validated against an eval. It also edits `tools`, so it belongs in new conversations where possible.